**Preventing a risky step from going to the wrong destination**

Text planted in an email or ticket can try to steer Claude toward an attacker's URL or payee, and an application that copies the value from the tool call would act on it. The remedy on the Claude API is to let the application's own data decide: define the tool so that it takes only an ID for your code to look up, or compare the incoming value with a list you maintain. Injected output can still influence which listed value Claude chooses.